# Review of a draft rollout plan for Claude for Government

A tenant administrator, who manages the agency's deployment (its tenant), submitted this plan for review. Comments follow each line.

**"Day one: tell members to sign in, then finish setup."**
Reverse this. Members can sign in only after the tenant has a verified email domain and is connected to the agency's identity provider. Both are handled in the setup wizard, opened with **Resume setup** in the tenant view of the web portal.

**"Select Claim on the Domains step, and the domain is done."**
Claiming is only the start. Enter the agency domain from your own email address first and select **Claim**, which reveals a DNS record. Your DNS administrator has to publish that record, and you select **Verify now** after it is live. Add the DNS administrator to the plan.

**"Find out whether SAML is possible."**
It is. The **Single sign-on** step accepts either OIDC or SAML. It displays values that you paste into an application you create in the identity provider. With SAML, the provider's metadata XML goes on the **SAML** tab.

**"If we use OIDC, select Connect, sign out, and try it tomorrow."**
Change this line. **Connect** applies the connection to everyone straight away, and you are not exempt. Select **Test sign-in** while you are still signed in.

**"Add the second organization on Organizations."**
Incomplete. Expanding **Add organization**, filling in the form, choosing a billing account, and selecting **Add** creates it. Two tasks remain. On **Seats**, give it seats from the billing account's pool and select **Save**. Then give it a routing rule, the kind of rule that decides which organization people land in.